# Reference card: will the Anthropic Ruby SDK try this request again?

A retry is an automatic repeat of a failed Claude API request. The tables below describe the default behavior of the Anthropic Ruby SDK.

**Failures that qualify**

| Failure | Retried by default |
|---|---|
| Connection error | Yes |
| Timeout | Yes |
| 408 Request Timeout | Yes |
| 409 Conflict | Yes |
| 429 Too Many Requests | Yes |
| Any 5xx server error | Yes |

**Response headers that take part**

| Header | Effect |
|---|---|
| `x-should-retry` | Its value, `true` or `false`, replaces the status code as the basis for the retry decision. |
| `retry-after` | It gives the length of the pause before the next attempt. Without it, the SDK applies a short exponential backoff. |

The status rows of the first table therefore hold only for responses that lack `x-should-retry`. A 500 response marked `x-should-retry: false` is not repeated.

**How many attempts**

The `max_retries` option counts retries, not attempts. Its default of 2 allows the original request plus two more, three in total. A value of 0 disables retrying.

```ruby
# Applies to every request made by this client
anthropic = Anthropic::Client.new(max_retries: 0)

# Applies to this call only
anthropic.messages.create(
  max_tokens: 1024,
  messages: [{role: "user", content: "Hello, Claude"}],
  model: :"claude-opus-5-6",
  request_options: {max_retries: 5}
)
```

The client-level setting goes directly into `Anthropic::Client.new`, whereas the per-call setting is nested inside `request_options`.